**What each catalog entry must contain**

Mei wrote a Model Context Protocol (MCP) server for her design agency, and its catalog of agent guides returns only a title and a one-line summary per guide. A partner's host application treats the entries as malformed.

Under the MCP Skills Extension, SEP-2640 (created 2026-04-23), each entry in a `skills/list` result has three required fields:

- `uri`: the resource URI of the skill's `SKILL.md`, such as `skill://git-workflow/SKILL.md`.
- `frontmatter`: a verbatim copy of the `SKILL.md` YAML frontmatter, rendered as JSON.
- `resources`: the skill's files.

A skill here is a directory of workflow instructions built around `SKILL.md`. Mei moves her title and summary into that file's frontmatter as `name` and `description`, copies the whole frontmatter unchanged into `frontmatter`, and adds the other two fields. SEP-2640 is Final and kept as a historical record, so she should compare her work with the current MCP specification too.